Priya, a product manager at a software company, has two requests on her desk. Support wants to type a short command in a Zoom channel and get an automated reply. Account managers want a button that posts a summary under their own names, in line with the channels they belong to. She needs to tell engineering what to build each on.

The decision checklist in the team-chat skill of the partner-built Zoom plugin (Anthropic's knowledge-work-plugins repository) separates these cases. When the need is to post to a channel "as a bot" and handle slash command interactions, it says to use the Chatbot API. When the need is to post "as the user" and respect the user's channel membership, it says to use the Team Chat API. Support's request maps to the Chatbot API, and the account managers' request maps to the Team Chat API.